To report how a one-click email action turned out, a handler in Anthropic's email-agent demo (in the claude-agent-sdk-demos repository) must supply a boolean `success` and a human-readable `message`. It can also attach structured `data`, offer follow-ups in `suggestedActions`, or ask for an inbox refresh with `refreshInbox`, but those three may be left out. The demo's action-creator skill calls this return value an `ActionResult` and says handlers always return one. A failure result can carry only the two required fields:

```typescript
return {
  success: false,
  message: `Failed: ${error.message}`
};
```